**I'm writing our on-call runbook. What are all the ways a Claude Managed Agents webhook endpoint ends up `disabled` without anyone touching it?**

Anthropic does this in three cases in the Managed Agents beta and records a machine-readable `disabled_reason` each time:

- The endpoint answers with a `3xx`. Immediate: `auto-disabled: endpoint URL returned a redirect (3xx)`.
- The URL resolves to a non-public IP address when Anthropic connects. Also immediate: `auto-disabled: endpoint URL resolved to an invalid address`.
- Deliveries fail continuously for a sustained period: `auto-disabled after sustained delivery failures`.

Recovery is identical for all three: fix the cause, then re-enable the endpoint in the Claude Console, unless you replaced it with a new endpoint. Note in the runbook that events emitted during the disabled period are not replayed.